The current Claude tokenizer, which determines how text is counted in tokens, was introduced with Claude Opus 4.7. On it, 1M tokens corresponds to roughly 555k words or 2.5M Unicode characters. Models that came before it fit about 750k words into 1M tokens. A 1M-token context window, such as the one on Claude Fable 5.2, accordingly holds fewer words on the current tokenizer than the older ratio would suggest.